A marketing analyst named Tomás has just worked out, in a long conversation with Claude, which campaigns brought in the most sign-ups last quarter. His director and two teammates need to see the result, and he wants it kept somewhere they can open it.

With the Sigma connector for Claude, he can ask Claude to build a Sigma workbook. The workbook saves the analysis in a dashboard, and the dashboard can then be shared with others. The order of work is the one the connector's marketplace listing describes: first explore and query the data in Sigma from the Claude interface, then have Claude build the workbook. The connector's tool list includes `build_workbook`. For Tomás, the last step is a request such as "Build a Sigma workbook from this analysis so I can share it with my team."